**We have a pile of skills and agent files from our previous setup. Do those matter for how often Claude Fable 5.2 hands work to subagents?**

They can. A standing instruction to delegate, meaning a line that tells the model to pass work to a subagent, can sit in a skill or an agent file as easily as in the system prompt. Read all three kinds of file before you migrate to Claude Fable 5.2 so you know which delegation lines exist.

Then test. If Claude Fable 5.2 delegates more than your tasks need, remove the lines you no longer need. It's worth the effort because subagents can account for a large part of what a session costs.